Watching monitors and alerts is a common use of Claude Tag, which puts Claude in Slack channels on Team and Enterprise plans. It covers two kinds of work: dashboard checks that run on a schedule, and investigation of alerts as they arrive. This use needs a monitoring connection, such as Datadog, Sentry, or PagerDuty. A connection is an external service an admin has connected for the channel, and Claude Tag has no access of its own to such systems at the start.